A shop owner's Claude Code skill drafts product listings, and its instructions mention a handling fee of $1.00. The amount comes out mangled when he passes two arguments, because `$1` is the placeholder for the second one.

A backslash escape fixes it. To keep a literal `$` before a digit, before `ARGUMENTS`, or before a declared argument name, he puts a single backslash directly in front of the token:

```markdown
Mention the handling fee of \$1.00.
```

The escape has limits. A backslash before any other `$` is left unchanged in the content. A doubled backslash such as `\\$1` is no escape: both backslashes stay, and `$1` still expands to the argument value. The escape also covers only argument placeholders, so a backslash doesn't stop Claude Code from substituting a `${CLAUDE_*}` variable, such as `${CLAUDE_SESSION_ID}`, where that variable applies.